**We'd like Claude uploads from our PHP batch job to lapse after ten minutes, or failing that, after six months. Are either of those allowed?**

Neither fits. In the Anthropic PHP SDK (0.43.0 or later, no beta header), the `expiresInSeconds` parameter of `$client->files->upload()` sets when a Files API file expires, and it takes a whole number from 3,600 (1 hour) to 7,776,000 (90 days). Ten minutes is under the minimum and six months is over the maximum. The clock starts at the upload.

```php
$file = $client->files->upload(
    file: FileParam::fromString($content, 'batch.txt', contentType: 'text/plain'),
    expiresInSeconds: 3600,
);
```

Pick the value carefully, because it can't be changed later. Expiry also isn't a guaranteed-deletion control.